**Rereading an earlier side-question answer**

*I ask Claude Code quick side questions with `/btw`, close the panel, and then forget what it said. Do I really have to ask the same thing again?*

No. Type the command bare, with nothing after it:

```
/btw
```

Claude Code 2.1.212 (July 17, 2026) changed bare `/btw` to reopen the side-question panel on your most recent exchange. From there you can browse earlier answers, so the one you forgot doesn't have to be the latest. The word "bare" matters: this behavior applies to `/btw` typed without a question following it. If nothing like this happens, run `claude --version` to check that you're on 2.1.212 or later.